Structured outputs power the extraction stage of the Claude Cookbook knowledge graph pipeline, written in Python. One structured-output call per document, made to `claude-haiku-5-5`, returns typed entities and subject–predicate–object triples. That single call replaces two trained components: a named-entity recognition (NER) model and a relation classifier. A Pydantic schema describing the output is the only "training" required, and no training data is needed.